**Can Claude read an MCP resource that nobody attached?**

*Q: My understanding is that Claude only sees an MCP resource after a person attaches it. So I can keep things there that Claude shouldn't read, right?*

That belief is wrong for Claude Code. Claude Code has built-in tools for listing and reading MCP resources (the data, such as documents, that a server offers), so Claude can find and read them itself even when nobody attached them. Attaching a resource with @ serves a different purpose: it is how a person makes sure Claude has that data. It isn't a gate that controls access. If Claude shouldn't read something, don't put it in a resource.